An organization may want one group of employees to see the Salesforce connector in Claude while another group does not. On Enterprise plans this is possible, and the result depends on the kind of role each person holds. Anyone left on a built-in role is shown all connectors (Claude's links to outside tools) that admins have enabled across the organization. To narrow the list for particular people, admins put them on a custom role, which shows only the connectors included in their roles.